**Q: As I understand it, the policy-starter skill forbids Claude from making up policy wording, so each rule either traces to something published or gets marked. Correct?**

Correct. Among its don'ts, the policy-starter skill in the ai-governance-legal plugin of Anthropic's claude-for-legal repository says, "Don't invent policy language." Every substantive rule in the draft AI usage policy has to be traceable to a cited source, or else carry this flag:

```
[review — adapted, no direct source]
```

A reviewing attorney should therefore find one of two things for each rule: a link back to a cited model policy, guidance document or regulation, or the flag showing that the language was adapted with no direct citation behind it.